Halfway through a live cooking class, Priya wonders how many billable minutes the session has used, even though most viewers are still watching. The client-side JavaScript `UsageTracker` in the Zoom plugin's minutes-calculation guide answers this with `calculateUsage()`, which works mid-session because anyone without a `leaveTime` is counted up to the current moment.

```javascript
calculateUsage() {
  const now = new Date();
  let totalMinutes = 0;

  this.participants.forEach(participant => {
    const endTime = participant.leaveTime || now;
    const duration = (endTime - participant.joinTime) / 1000 / 60;
    totalMinutes += duration;
  });

  return {
    sessionDuration: (now - this.sessionStart) / 1000 / 60,
    totalParticipantMinutes: Math.round(totalMinutes * 100) / 100,
    participantCount: this.participants.size
  };
}
```

Priya gets three values back: the session's length in minutes, the participant-minutes (each person's time added together, the Zoom Video SDK billing unit) rounded to two decimals, and the number of participants tracked.